Adding a newly researched company to a Common Room workspace takes the user's consent and one of two identifiers. `prospectorCompanyId` is passed if the company turned up in Prospector, and the domain is passed if it did not. Either way the organization is created through `commonroom_create_object`, after the user says yes to "Want me to save [Company] to Common Room?" Claude is given this procedure by the account-research skill in the Common Room plugin of Anthropic's knowledge-work-plugins repository.